**`description` on an MCP `Resource`**

`description` is an optional string on the `Resource` type in the Model Context Protocol (MCP) 2026-07-28 schema, where a `Resource` is a known resource the server can read. It states what the resource represents. Clients can use this text to improve the LLM's understanding of the available resources, so it can be thought of as a "hint" to the model.

```json
{
  "uri": "file:///project/src/main.rs",
  "name": "main.rs",
  "description": "Primary application entry point"
}
```